**I pulled last month's cost by tag twice, two weeks apart, and got different figures for one code. Did I make a mistake?**

Not necessarily. In the Usage and Cost Analytics API, a past month's total for a project or a project tag value can change after the month ends. That can happen even when the report's rows added up correctly to the overall total the first time. No fixed date marks a month as final.

Build this into your process: keep a copy of each month's report when you request it, then request that month again later and compare the rows with your saved copy. Reports by project and project tag are a beta feature for Claude Enterprise organizations with access to project tags.